**I'm a marketer with no coding background, and I heard someone at Zapier say that marketers who wait on engineers will fall behind those who know where to aim AI tools. Did I get that right?**

Yes, that matches what Matt Brown said. Brown is Zapier's Senior Manager of Influencer Marketing, and in Anthropic's customer Q&A he was asked whether Claude Cowork changes what it means to be good at the job. His reply was a prediction: "The marketers who win will be the ones who know what to point the tools at, not the ones waiting for an engineer to build it for them." Brown had himself used Cowork to build a live influencer marketing dashboard on GitHub Pages, with Claude handling chart design, code generation and debugging while he reviewed each iteration.